An open-air cinema in Paris decides each evening whether to screen, using a Python SDK script that used to demand the weather lookup by name. Claude Opus 5.6 returns a 400 error for a forced tool call, so the script now names the tool in the prompt, sets `tool_choice` to `auto`, and turns on strict tool use:

```python
client.messages.create(
    model="claude-opus-5-6",
    max_tokens=1024,
    tools=[{**tool, "strict": True} for tool in tools],
    tool_choice={"type": "auto"},
    messages=[
        {
            "role": "user",
            "content": "What is the weather in Paris? Use the get_weather tool.",
        }
    ],
)
```

The list comprehension makes every entry in `tools` strict, which may be too broad for the cinema's real tool list. Add `strict: true` only to custom tools whose `input_schema` fits the JSON Schema limitations. One such limitation is that every object must set `additionalProperties: false`. Claude Opus 5.6 might not call `get_weather`, so the script also handles a response without a `tool_use` block.